# Comparison: what happens to an inline comment in Claude Code Action

In Claude Code Action (anthropics/claude-code-action), an inline comment is created with the tool `mcp__github_inline_comment__create_inline_comment`. Its fate depends on one argument in the tool call, on how the run ends, and on how the action is configured. A buffered comment is one that is held back for later handling. Classification is the check that tells real review comments apart from test or probe comments.

| Situation | Result |
|---|---|
| The call passes `confirmed: true` | The comment posts immediately. |
| The call omits `confirmed: true` and the session ends | The comment is buffered, then classified. A real review comment posts, and a test or probe comment is filtered out. |
| The call omits `confirmed: true` and the run is cancelled, times out or crashes first | The buffered comment is not posted. |
| The action uses a custom `ANTHROPIC_BASE_URL` | Buffered comments are posted with no classification. |
| The action has `classify_inline_comments: 'false'` | Classification is disabled entirely. |

The two controls work at different levels. `confirmed: true` belongs to an individual tool call and decides whether that comment goes out right away. `classify_inline_comments: 'false'` is set on the action itself and turns classification off altogether.

A custom `ANTHROPIC_BASE_URL` also leaves buffered comments unclassified, even without that setting. Anyone who expects test or probe comments to be filtered should check whether the workflow uses a custom base URL.